**Why the stakeholder-summary skill counts escalations**

Anthropic's claude-for-legal repository contains a commercial-legal plugin for in-house contract work. One of its skills, `stakeholder-summary`, turns a completed contract review into a short summary for the business person who asked for the contract. Before writing, the skill has Claude perform a step called escalation-fan-out reconciliation.

The step addresses a mismatch between two parts of the plugin. An upstream review is a one-to-many producer: across its findings it can name several escalation targets, meaning approvers who need to see an issue, such as the Deputy GC, CISO, Privacy Officer, CFO and business owner. The `escalation-flagger` skill, which does the routing, handles a single finding at a time. With nothing to reconcile the two, the Deputy GC could see the memo while the other four approvers never do.

Reconciliation consists of two counts and a subtraction. The first count, N, comes from the review memo. Claude looks for the routing or escalation block at the end of the review, or for "escalate to [X]" tags on individual findings, and de-duplicates by approver name, so that a person named for two findings adds one to the total. The second count, M, comes from the review folder or matter folder. There Claude reads the `escalation-*.md` drafts that `escalation-flagger` has produced since the review was written, each of which names one approver.

The difference is the gap. With N approvers named and M drafts in existence, (N − M) escalations have not been routed.